A student new to a consumer clinic hopes that an AI tool will pick the best argument for vacating a default and hand over something ready to submit. The `/legal-clinic:draft` skill in Anthropic's claude-for-legal repository states limits that rule this out. It does not produce final work product: it writes a first draft, the student revises and the professor reviews. It does not guess at missing facts, and flags them for the student to get. It does not file documents; the student files per clinic procedure after review.

Strategy and legal theory stay with her. The draft follows the most common approach for the document type, and she decides whether that is right for this client. The skill also does not replace jurisdiction-specific research. It applies ingested local rules and flags where rules weren't ingested or might have changed.